**How can I block outside websites in the Claude Code desktop app's browser without breaking local previews?**

*I run IT for our dev team. I want to shut off external web browsing inside the desktop app, but our engineers rely on previewing their dev servers. Is there one switch for that?*

Yes. The setting you want is `disableBrowserExternalNavigation`. Turning it on ends external browsing in the desktop app's Browser pane for everyone, meaning both the people using the app and Claude. Previews of localhost dev servers in the Code tab are unaffected and go on working.

You can only set it in managed settings, the configuration your organization deploys. It applies to the desktop app alone, since the terminal CLI ignores the key. If you leave it unset, which is the default, external browsing remains available.